Site reliability engineer Noor pulls latency numbers into Claude Code through an MCP server, an external service that gives Claude tools, and then pastes them into a spreadsheet to see the trend.

The built-in mod `cc-plugin-easel` gives Claude a tool for drawing charts. It can also chart MCP results automatically when they are in a supported time-series format, such as a Prometheus range query result. It is on in sessions that meet its requirements, which include a claude.ai subscription sign-in, Claude Code v2.1.321 or later (v2.1.326 or later for Team and Enterprise), and macOS or Linux outside WSL.

Noor checks for it by searching the **Built-in** tab in `/plugin`, or the **Installed** tab before v2.1.333. To turn it off, she disables it in `/plugin`. To stop only the automatic charts, she turns off **Auto charts** in `/config`.